The prefix `slws_` marks a workspace identifier in Anthropic's Terraform resource for Slack channels set up for Claude Tag. Under the model, instructions and guest policy schemas of the `sources` attribute, the workspace's identifier is a string listed as read-only. The `anthropic_beta_claude_tag_slack_channel` resource names it `slack_workspace_id` and places it in the `slack_workspace` block.

```text
sources.model.slack_workspace.slack_workspace_id
sources.instructions.slack_workspace.slack_workspace_id
sources.guest_policy.slack_workspace.slack_workspace_id
```